**If I nail every question that cold-call-prep predicts, I've basically seen what my professor will ask, haven't I?**

No, and the skill says so directly. `cold-call-prep`, in the Law Student plugin of Anthropic's claude-for-legal repository, lists "Be the professor" first among the things it does not do. Its wording is: "The actual cold-call can go anywhere. This skill predicts patterns; professors surprise." What it offers is a set of 6-10 likely questions drawn from recurring categories (Facts, Holding, Reasoning, Application and Policy), weighted to the professor's known tendencies. A clean drill shows that you handled those predicted questions, but the skill does not claim they match what will be asked in the room.